To keep a role inside one workspace on Claude Platform on AWS, allow the service wildcard on that workspace's ARN:

```json
{
  "Effect": "Allow",
  "Action": "aws-external-anthropic:*",
  "Resource": "arn:aws:aws-external-anthropic:us-west-2:123456789012:workspace/wrkspc_01AbCdEf23GhIj"
}
```

Then add a second IAM statement allowing `aws-external-anthropic:CallWithBearerToken` on `Resource: "*"`, unless the role uses SigV4 only. Claude Console access stays out: `AssumeConsole` binds to no workspace ARN, so the wildcard statement misses it, and a single-workspace role should not hold it. This two-statement pattern is called per-customer workspace isolation.